**Handing billing duties from one person to another**

*Marco is taking over the organization billing role on Claude Platform, and Lena is going from billing back to user. I assumed workspace access stays put unless I edit it. Right?*

It doesn't stay put; both changes have side effects. Once Marco is promoted to billing, he gains access to all workspaces automatically, and a promotion to organization admin would do the same. Lena's demotion works in reverse. When an admin or billing member is moved down to user or developer, the automatic access goes away, and she is left only with workspaces in which someone manually assigned her a role. If she needs others afterward, she has to be added to each one manually, like any user or developer.